**A deploy that paused the refresh worker**

A market-report tool has a background worker that re-sends the last Claude request while analysts read. One afternoon a deployment took the worker down for nine minutes, and its catch-up request cost far more than usual.

The worker sends keep-alive requests for the Claude API's 5-minute prompt cache, and they cannot revive an entry that has lapsed. After expiry, the next request, keep-alive or not, re-writes the cached prefix at the cache write price.

The schedule that avoids this is strict. The first keep-alive goes out within 4 minutes of the previous request's start, then one every 4 minutes, until the analyst's next turn arrives or the session ends. The cache's lifetime runs from when a request starts, not when it finishes, so a report that took three minutes to generate leaves only about one minute before the first keep-alive is due.